**`tools.agent_toolset_20260401.configs.write.permission_policy`**

This attribute of the `anthropic_beta_bedrock_agent` resource, which the Anthropic Terraform provider uses for a Managed Agents agent on Amazon Bedrock, holds the permission policy of the `write` tool. A permission policy controls whether tool calls are auto-approved or require confirmation. Three nested attributes are available, all optional: `always_allow`, `always_ask` and `auto`. The schema gives each one its own nested entry but lists no fields inside any of them.